A below-level math worksheet can look supportive and still count as a failure. Teaching the algorithm before students understand the concept is one way. Handing out a template already filled in except for the answer is another. Turning a task that called for open production into multiple choice is a third. Together with keyword strategies, these are the failure modes for below-level scaffolds that Anthropic names under rule R4 in the math reference of its `k12-lesson-differentiation` skill, which adapts an existing lesson into below, at and above tiers.